**What Claude reads when three levels each give guidance**

Imagine the organization's Slack defaults say "Keep answers short.", the workspace says "Use metric units." and the channel says "Focus on the billing service." All three apply, joined from broadest to nearest and separated by blank lines:

```text
Keep answers short.

Use metric units.

Focus on the billing service.
```

Had no level stored guidance, the result would be `null`. This joining is the inheritance rule for `instructions` in the Claude Tag API (beta, Claude Enterprise only).